Claude Haiku 5.5 thinks adaptively unless told otherwise, and adaptive is the only kind of thinking it offers. The `effort` parameter accepts levels from `low` through `max` and defaults to `medium`. Thinking can be switched off with this setting:

```
thinking: {type: "disabled"}
```

That value is accepted only at effort `high` or below, so it cannot be combined with a level above `high`, such as `max`.